An analyst at a university knows that his Claude Enterprise organization has well over a hundred project label names, yet his export stops at exactly 20 rows. He would like the whole set in one response.

The 20 is the default page size of List Project Tag Keys in the Claude Admin API. The optional `limit` query parameter sets the number of tag keys per page. It defaults to `20` and ranges from `1` to `1000`. He raises it:

```bash
curl "https://api.anthropic.com/v1/organizations/apps/project_tag_keys?limit=1000" \
    -H 'anthropic-version: 2026-10-21' \
    -H 'anthropic-beta: ce-project-tags-2026-10-09' \
    -H "Authorization: Bearer $ANTHROPIC_API_KEY"
```

If the response's `next_page` cursor is `null`, there are no more results. Otherwise he passes it as `page`. The endpoint is in beta for eligible Claude Enterprise organizations and accepts an organization-level Admin API key with the `read:project_tags` scope.